**`claude_skill_served_version_updated`**

`claude_skill_served_version_updated` is a Claude compliance activity, listed by `GET /v1/compliance/activities`, that records an update to a skill's served version, meaning the version that members get. Three things cause it: an administrator or the owner chose a version, a saved version became the served version, or an accepted library submission was published into the skill. A new version that is served as soon as it is saved may appear only as `claude_skill_version_created`. For a skill that works as a plugin, `claude_plugin_served_version_updated` is recorded instead.